**Decision guide: does the monday.com connector for Claude cover the job?**

The monday.com AI Connector, listed in the Claude marketplace, connects agents and AI assistants to monday.com. The questions below match common needs against what its listing claims.

**Is the need project or task tracking?** The listing says teams made up of people and agents use monday.com as a task tracker and project tracking hub. The examples given are campaign and event planning; tracking of milestones, dependencies and workload; approval workflows and request intake; and status updates shared across projects and portfolios.

**Is it about customers and sales records?** monday.com is also described as a CRM (customer relationship management system) for managing leads, contacts and deals.

**Is a particular deliverable wanted?** Agents using the connector can turn meeting content into meeting tasks, create a campaign brief and produce a sprint summary.

**Does it concern incoming requests or service levels?** Request triage is covered, and so is monitoring SLA (service-level agreement) performance.

**Is it a question to be looked up?** The connector lets agents answer questions using monday.com's official knowledge base.

**Should a process be automated or reused?** Agents can plan and build automations and multi-step workflows. They can also run and save reusable code actions.

**Are other agents involved?** Configuring other monday.com agents is among the listed capabilities. The listing groups it with the knowledge base, automation and code action features as going beyond day-to-day work management.